**Translating old Claude Code tool names to current ones (TypeScript Agent SDK)**

The tool now called `Agent` was earlier named `Task`, and `TaskStop` is the current name for both `KillShell` and `KillBash`. Those older spellings continue to work in the `tools` and `disallowedTools` options, in hook matchers, and in permission rules. To convert one in code, look it up in a readonly string-to-string record exported by the Claude Agent SDK from v0.3.301, currently alpha: `LEGACY_TOOL_NAME_ALIASES`.

```typescript
import { LEGACY_TOOL_NAME_ALIASES } from "@anthropic-ai/claude-agent-sdk";

console.log(LEGACY_TOOL_NAME_ALIASES["Task"]); // "Agent"
console.log(LEGACY_TOOL_NAME_ALIASES["KillShell"]); // "TaskStop"
```